**Q: Our prototype uses `web_search_20260318` on the Claude API, and production will run on Microsoft Foundry hosted on Azure. Does the tool carry over as is?**

Not that version. On Microsoft Foundry (hosted on Azure), web search is available through the Messages API on all models, but only as the basic tool, `web_search_20250305`. Dynamic filtering, in which Claude writes and runs code to filter search results before they reach the context window, isn't offered there.

The same limit applies to Claude Models on Google Cloud (Google managed): Messages API, all models, basic tool only. For either platform, switch the tool version to `web_search_20250305` and test your prompts without dynamic filtering.